For an escape-room booking agent, a developer copied the request from one Python example and the loop body from another. She is unsure whether the two halves belong together, since only one example has an extra setting on its requests.

Both come from Anthropic's tool-using agent tutorial for the Claude API, which builds an agent on `claude-opus-5-6` in stages called rings. Ring 2 is the agentic loop with one tool, `create_calendar_event`. Each of its requests includes this argument:

```python
tool_choice={"type": "auto", "disable_parallel_tool_use": True}
```

Its loop takes a single `tool_use` block (a request to run a tool) from each response. Ring 3 adds `list_calendar_events` and covers parallel calls. It omits `tool_choice`, iterates over every `tool_use` block in `response.content` and returns all the results in one user message. She should keep each pairing intact: the Ring 2 setting with one-block handling, or no `tool_choice` with handling for all blocks.